A workbook with 3 million used cells, counted over all its sheets, falls in the higher-risk middle band for Claude for M365 in Excel. That band runs from 1 to 5 million cells and calls for narrower requests. Below 1 million, Claude works well, while anything beyond 5 million is use at your own risk. These ranges show direction rather than measured values, and no sharp threshold separates them.